Negligence per se is listed among the negligence-related torts in the claim-chart skill of Anthropic's claude-for-legal repository, with four baseline elements. The defendant violated a statute, ordinance, or regulation. The violation proximately caused the plaintiff's injury. The plaintiff is in the class of persons the statute was designed to protect. The harm is of the type the statute was designed to prevent. The skill treats this list as a baseline to be confirmed against the user's jurisdiction, not as controlling law.